**Skipping approval prompts for chosen tools in the Agent SDK**

To let an agent read and search files with no prompt, put `["Read", "Glob", "Grep"]` in the Claude Agent SDK's auto-approval list, called `allowed_tools` in Python and `allowedTools` in TypeScript. Some calls are excluded from this auto-approval, reads from network paths being one example. The list is not a way to restrict the agent, because Claude can still call tools that aren't on it. When such a call requires approval, the permission mode and the `canUseTool` callback decide the outcome.